**Decision guide: what to do when debugging stalls**

The Debugging Guide for Autonomous Development, a prompt in the archived repository anthropics/riv2025-long-horizon-coding-agent-demo, gives its coding agent several ways to decide on a next move.

**Has the problem been thought through?** If not, the Think tool comes first. The guide's core principle, "Think First, Act Second", requires it before any attempt at a solution, on the grounds that thinking is an investment that prevents cascading failures and not overhead.

**Is the error a known one?** For "Port already in use", check with `lsof -i :<backend_port>`, kill the process with `pkill -f "node server"` and restart the server. For "Cannot read property of undefined", log the object before accessing it, add existence checks and look at async timing.

**Is an anti-pattern at work?** The guide lists five: making multiple changes at once, ignoring error messages, assuming without verifying, fixing symptoms rather than causes, and skipping git commits. Its remedies are to change one thing, test and repeat; to read the full stack trace; to confirm with logs or tests; to ask "why" until the root cause is found; and to commit working states before risky changes.

**Have 15 minutes passed while stuck?** The 15-Minute Rule applies. The agent holds a Think tool checkpoint:

```
[Think]: "I've tried X, Y, Z. Let me reconsider:
- Assumptions I'm making?
- What haven't I checked?
- Can I simplify the problem?
- Should I try a different approach?"
```

Next comes a git checkpoint:

```bash
git add .
git commit -m "WIP: Debugging [issue]"
```

The agent then asks whether the feature can be implemented differently, whether a simpler solution exists, or whether a temporary workaround is possible.